**Throughput of raw video in the Zoom Windows Meeting SDK**

The Zoom plugin in the anthropics/knowledge-work-plugins repository includes a guide to capturing raw video with the Windows Meeting SDK. Raw video comes as uncompressed YUV420 (I420) frames, which store a full-resolution brightness plane and two quarter-size color planes, so the data rate follows from frame rate and frame size.

According to the guide, 720p and 1080p streams both typically arrive at about 30 fps, and lower resolutions at roughly 15 to 30 fps. One 720p frame (1280x720) occupies 1.38 MB, and one 1080p frame (1920x1080) occupies 3.11 MB. At 30 frames per second those sizes become about 41 MB/sec and about 93 MB/sec. For high performance the guide recommends buffering and separate processing threads.

That advice matters most inside `onRawDataFrameReceived`, the callback through which each frame is delivered. It should hand the frame off and return. The guide contrasts the fast and slow patterns in one function:

```cpp
void onRawDataFrameReceived(YUVRawDataI420* data) {
    // Fast: Just save to buffer/queue
    frameQueue.push(data);  // Process in separate thread
    
    // Slow: Heavy processing here
    ConvertToRGB(data);     // May drop frames!
    EncodeToH264(data);
    SaveToDisk(data);
}
```

Converting to RGB, encoding to H.264 or writing to disk inside the callback may cause dropped frames.

An application can also reduce the load by asking for less data. `videoHelper->setRawDataResolution(...)` sets the resolution: `ZoomSDKResolution_360P` costs less CPU and bandwidth and is described as good for analysis, while `ZoomSDKResolution_1080P` gives better quality and is described as good for recording.